Coaching in PwC's Claude Code training is triggered when a session starts, and the trainee sees it on first interaction. Partner Ussama Baggili explained the mechanism in a Q&A with Anthropic: the training's project distribution has a `CLAUDE.md` file, and that file points Claude to a coaching workflow. Wired into this distribution is the component that PwC built to guide trainees, its Claude Code coach plugin.